A typo in the prompt template tells Claude to write pet-adoption bios in the wrong language. The shelter network's developer notices while 6,000 requests are still running in bulk and wants to halt them from a Python shell.

A Message Batch that is currently processing can be stopped through the cancel endpoint of the Message Batches API. In the Python SDK, the call takes the batch's `id`, which is returned at creation or found by listing batches:

```python
import anthropic

client = anthropic.Anthropic()

MESSAGE_BATCH_ID = "msgbatch_01HkcTjaV5uDC8jWR4ZsDV8d"

message_batch = client.messages.batches.cancel(MESSAGE_BATCH_ID)
print(message_batch.processing_status)
```

Right after the call, `processing_status` is `canceling`, so the stop is underway but not finished. The status becomes `ended` once cancellation is finalized. The ended batch might contain partial results for bios that were processed before the cancellation.